**In Anthropic's coding comparison of Claude Fable 5.1, Claude Opus 5.5 and Claude Sonnet 5.5, does each data point have the same number of runs behind it?**

It doesn't. Claude Fable 5.1 has a single run at its default effort, made on August 26, 2026. Counted over 478 problems of Anthropic's SWE-bench Pro subset, it solved 92.3% at $1.19 USD per solved task.

The other two models have two pooled runs at every plotted setting of effort, the control that trades cost for intelligence: `low`, `medium` and `high` for Claude Opus 5.5, and `medium` and `high` for Claude Sonnet 5.5. Those figures are counted over the same 478 problems, so the problem count is shared while the number of runs is not.